A small team maintains a helper that pulls a credit token out of every blocked Claude Fable 5 response, adds a beta header and passes both to a retry on Claude Opus 4.8. Two code paths forgot to call it, and those retries were billed as cache writes.

The refusal-fallback middleware in the Anthropic SDKs (Python, TypeScript, Go, Java and C#) removes that chore. It sends the `fallback-credit-2026-06-01` beta header automatically on every request, so client-side fallback from Fable 5 to Opus 4.8 gets cache-read billing on the cached prefix with no token handling by the developer. In Python, the installation needs no per-request `betas`:

```python
from anthropic import Anthropic, BetaFallbackState, BetaRefusalFallbackMiddleware

client = Anthropic(
    middleware=[BetaRefusalFallbackMiddleware([{"model": "claude-opus-4-8"}])],
)
state = BetaFallbackState()
```

Calls to `client.beta.messages` then run inside `with state:`. The team should not pass the server-side `fallbacks` parameter on this client, as the two approaches are mutually exclusive.